Whether an industry report runs 5-10 pages as a high-level overview or 20-30 pages as a deep dive is one of five choices made before the research begins. The others are how narrowly to define the industry, what the report is for (idea generation, pitch material, internal research or a client report), whether private companies join the public ones, and whether the angle stays neutral or follows a thematic thesis like "AI infrastructure buildout". These choices make up Step 1, Define Scope, of the sector-overview skill in Anthropic's anthropics/financial-services GitHub repository.